An agent was asked an hour ago to condense customer reviews for a hiking-gear store. The developer was not watching at the time, and dumping the run's events now fills his screen with nested JSON when he only wants the words.

With the `ant` CLI, he can list the events of the Claude Managed Agents session and pull out just the text. A session is one task's run of an agent, and `$SID` holds its ID:

```sh
ant beta:sessions:events list --session-id "$SID" --transform 'content.0.text' -r --format json
```

`--transform` takes a GJSON path, and `content.0.text` selects the `text` of the first item in each event's `content`. List endpoints in `ant` paginate automatically; `--max-items N` caps the total, while `--limit` only sets the server page size. `ant beta:sessions:events stream` would not help here, since it delivers only events emitted after the stream opens.